**Q: Where do I edit the rules Claude follows on all my Cowork tasks? I searched Settings and see two similar-looking fields.**

Open Settings and search for "instructions". The field called Instructions for Claude holds standing rules, such as tone, formatting and conventions, that apply to every task you run. Seeing two fields matters: if a separate field named Global instructions is also listed, use that one for Claude Cowork tasks. So in your case, write your Cowork rules in Global instructions. Someone whose Settings search shows no Global instructions field edits Instructions for Claude.